**Failing a job on an unpinned MCP launcher**

To make a CI job fail whenever a plugin's MCP server auto-launches a floating (unpinned) package that has no waiver, a consumer sets `fail-on-unpinned-autoexec: true`. Without it, the finding is annotated and nothing more. Detection itself is always on: each floating server produces a `::warning`, the summary shows an `Unpinned auto-exec` column, and the `scanned` and `pin-scanned` outputs carry `unpinned_autoexec_runtime` and `unpinned_autoexec_specs`. This split between constant detection and per-consumer severity is how the static pin check of scan-plugins, in anthropics/claude-plugins-community, is built.